A newly hired analyst opens his first draft of proposed trades for a client and wants to learn how to read it. The portfolio-rebalance-review skill in Claude for Financial Advisors lays its draft rebalance plan out in a fixed table:

```
| Account | Trade | Security | Shares/$ | What it addresses | Est. Tax Impact |
```

The `Trade` column reads Buy or Sell. The `What it addresses` column says what the trade changes, for example "brings Fixed Income back inside its band", and it never says why the trade should be made. The skill presents the table as a draft for the advisor to weigh, not as advice. It also tells Claude to include totals for estimated realized gains/losses, transaction costs and before/after drift, where drift is the allocation's departure from its target.